**Finding the event read limit of a self-hosted Managed Agents server**

The startup log of a self-hosted Claude Managed Agents server contains an `event read limit` line. It reports how many bytes of a single thread's events the server will load into memory. The number matters because a session ends when one of its turns reads a thread that exceeds it. By default the figure follows the memory limit of the container, which is what a configured value of `0` selects. The setting behind the log line is `limits.max_event_read_bytes`, with the environment variable `CMA_LIMITS__MAX_EVENT_READ_BYTES`.